Staff at a publishing company keep asking Kwame, their Claude administrator, which model to pick. He answers in chat messages, and people forget. Editors work in chat and Cowork, while a small engineering team works in Claude Code, where he would like to narrow the choices.

Claude Enterprise offers two separate controls for model governance. For chat and Cowork, an admin sets an organization default model from the admin console, which covers the editors. For Claude Code, an admin restricts model selection with `availableModels` in managed settings, the centrally set configuration for Claude Code, which covers the engineers. Kwame needs both, since one sets a default and the other restricts selection. Claude Console/API has no native UI for model governance; settings there are pushed to developer machines via MDM or config management.